**Q: Do I have to implement MCP's authorization spec for a server that talks over STDIO, or is that only for some setups?**

It depends on the transport, and for STDIO the answer is no. The Authorization framework in the Model Context Protocol (MCP) specification 2026-07-28 is for use with HTTP. Implementations using an HTTP-based transport SHOULD conform to it. Implementations using the STDIO transport SHOULD NOT follow it and instead retrieve credentials from the environment.

Your STDIO server should therefore get its credentials from its environment, while an HTTP version of the same server should conform to the framework. Clients and servers MAY also negotiate their own custom authentication and authorization strategies.